`POST /api/v1/series` submits custom metrics to Datadog. The datadog-api skill in Anthropic's claude-tag-plugins repository notes that it needs only the `DD-API-KEY` header, unlike nearly all endpoints in its reference, which also require `DD-APPLICATION-KEY`. The body holds a `series` array whose entries give the metric name, timestamp-value points, a type and tags:

```
{"series":[{"metric":"x","points":[[ts,val]],"type":"gauge","tags":[...]}]}
```